A financial analyst gave Claude her team's ratio method along with benchmark tables for five industries. Watching her token usage, she notices that a question about one retailer should hardly need the tables for technology, manufacturing and healthcare.

She has built a custom skill, a folder of instructions and supporting files that teaches Claude a specialized workflow. The strategy that fits is lazy loading, which the Claude Cookbook lists among its performance optimizations for custom skills. Lazy loading means that the skill's files are referenced only when they are needed, and its effect is reduced token usage.

In practice she keeps SKILL.md, the skill's main file, concise and under 5,000 tokens. The long tables move to separate documentation such as `REFERENCE.md`, to be referenced only for tasks that call for them.